# Version lookup: which Claude Code release brought which interface feature

When a teammate describes something on screen that you don't have, the difference may be your version. Run `claude --version` and compare the result with this table of August 2026 releases.

| Version | Date | What it introduced |
|---|---|---|
| 2.1.234 | August 17, 2026 | GitLab merge request badge; `selection:clear` keybinding action |
| 2.1.235 | August 18, 2026 | More accurate permission dialogs; a clearer context-limit error |
| 2.1.236 | August 19, 2026 | Screen reader support for the VS Code transcript |

**The badge** sits in the footer and statusline, shows MR !N, and marks the merge request as draft, pending or green. The right version is not sufficient alone, because the repository needs a GitLab remote and the glab CLI has to be authenticated.

**`selection:clear`** is an action that you bind to a key. Pressing that key removes an in-app text selection, in the agents view as well.

**Permission dialogs** were changed so that their wording and their "don't ask again" options always reflect the real scope of the grant. When the contents can't be displayed completely, "don't ask again" is not offered.

**The context-limit error** began saying when auto-compact is off, and it directs you to `/config` to switch it back on.

**Screen reader support** was released for VS Code. It added per-turn heading navigation, along with live announcements for replies, permission requests, errors and status changes.